A QA lead, Olga, uses a Claude Code mod that launches a subagent to triage flaky tests. After she clicked **Stop** on a running turn, the mod logged that triage had begun, but no subagent ever appeared and no error was thrown.

The mod treated a resolved call as success. In the Claude Code mods API, a refused `$.agent.spawn` resolves with `{ deny: '<reason>' }` and starts no subagent. Following a user interruption, the reason reads `the session was stopped and nobody has sent input since`, so the result is:

```javascript
{ deny: 'the session was stopped and nobody has sent input since' }
```

The mod should check the result for `deny`, keep the call's arguments when that string is present, and spawn again from a `turn.complete` hook. Refusals continue until Olga's next input, and this handling requires Claude Code v2.1.304 or later.